`web_tools.enabled` has a conditional default on a self-hosted Claude Managed Agents server. It is `false` when no other `web_tools` setting is present, and `true` once one is set, for example `web_tools.allowed_domains`, `web_tools.blocked_domains` or `web_tools.max_content_tokens`. The value decides whether agents can use the `web_search` and `web_fetch` tools. The environment variable for it is `CMA_WEB_TOOLS__ENABLED`.